**The `build-zoom-virtual-agent` skill in the Zoom plugin**

Anthropic's GitHub repository anthropics/knowledge-work-plugins holds a partner-built Zoom plugin, a Claude plugin for planning, building and debugging Zoom integrations. One of its skills is `build-zoom-virtual-agent`, invoked as `/build-zoom-virtual-agent`. It is a reference skill for Zoom Virtual Agent and is meant to be used after a request has been routed to a virtual-agent workflow. The front matter of its SKILL.md states the purpose and the four phrases that trigger it:

```yaml
name: build-zoom-virtual-agent
description: "Reference skill for Zoom Virtual Agent. Use after routing to a virtual-agent workflow when implementing web embeds, Android or iOS wrapper integrations, knowledge-base sync, lifecycle handling, or troubleshooting."
triggers:
  - "virtual agent"
  - "zva"
  - "virtual assistant sdk"
  - "knowledge base sync"
```

The background material spans four areas. The first is campaign and chat embeds on the web. The second and third are mobile wrappers: WebView on Android and WKWebView on iOS. The fourth is knowledge-base sync together with custom API ingestion.

Detail is kept in supporting files that the skill links to. Architecture and lifecycle are covered in `concepts/architecture-and-lifecycle.md`, and use cases in `scenarios/high-level-scenarios.md`. Three files sit under `references/`: `versioning-and-drift.md`, `samples-validation.md` and `environment-variables.md`. For problems there is `troubleshooting/common-drift-and-breaks.md`, and `RUNBOOK.md` supplies a 5-minute preflight and debugging checklist. The skill also links to Zoom's official documentation at https://developers.zoom.us/docs/virtual-agent/, which has separate web, Android and iOS pages.